# Worked example: highlighting Claude API PDF citations with PyMuPDF

A reader wants to see the exact sentence behind an answer. PDF citations from the Claude API locate a passage by page number only and give no position on the page. The Claude Cookbook's Citations notebook fills that gap in Python with PyMuPDF, a third-party library imported as `fitz`: it searches the cited pages for the quoted text and saves a new annotated PDF.

In the code below, `response` is the result of a `client.messages.create` call to `claude-sonnet-5-5` that included the PDF with citations enabled.

```python
import fitz  # PyMuPDF

pdf_path = "data/Amazon-com-Inc-2023-Shareholder-Letter.pdf"
output_pdf_path = "data/Amazon-com-Inc-2023-Shareholder-Letter-highlighted.pdf"

pdf_citations = []
for content in response.content:
    if hasattr(content, "citations") and content.citations:
        for citation in content.citations:
            if citation.type == "page_location":
                pdf_citations.append(citation)

doc = fitz.open(pdf_path)
for citation in pdf_citations:
    text_to_find = citation.cited_text.replace("\u0002", "")
    start_page = citation.start_page_number - 1
    end_page = citation.end_page_number - 2
    for page_num in range(start_page, end_page + 1):
        page = doc[page_num]
        text_instances = page.search_for(text_to_find.strip())
        if text_instances:
            for inst in text_instances:
                highlight = page.add_highlight_annot(inst)
                highlight.set_colors({"stroke": (1, 1, 0)})
                highlight.update()
        else:
            print(f"{text_to_find} not found on page {page_num + 1}")

doc.save(output_pdf_path)
doc.close()
```

The first loop gathers citations of type `page_location`, the type used for PDFs. It tests every content block before reading `citations`, since some blocks have none.

The second loop converts page numbers into PyMuPDF's 0-based indexes. Take a citation with `start_page_number` 1 and `end_page_number` 2. Subtracting 1 from the start gives 0, subtracting 2 from the end gives 0, and `range(0, 1)` visits `doc[0]` only, which is page 1.

On each visited page, `search_for` returns the matches. Every match gets a highlight annotation, the stroke color `(1, 1, 0)` makes it yellow, and `update()` follows. The annotated copy is written to `output_pdf_path`.